# Where the known mismatches are listed

Priya leads a small team that is adding video meetings to a tutoring app written once for both iPhone and Android. Her developers keep finding places where the documentation, the sample app and the code disagree, and she wants a single list of the known mismatches.

One such list exists in the Zoom partner-built plugin in the anthropics/knowledge-work-plugins GitHub repository. The plugin's Meeting SDK skill contains a React Native troubleshooting file titled "Deprecated and Contradictions Notes," at this path:

```
partner-built/zoom-plugin/skills/meeting-sdk/react-native/troubleshooting/deprecated-and-contradictions.md
```

The file records inconsistencies observed from analyzed package and source artifacts of Zoom's React Native Meeting SDK wrapper. Its six items cover reference URL naming, Meeting SDK versus Video SDK wording, the example's password prompt, Android bridge fragility, event model limitations, and version caveats in the demo docs. Priya's team can check each surprise against those six headings.